**When the lead asks for more helpers than there are slots**

A lead agent may request more helpers than the team can run together. In the Claude Cookbook's lead-and-helpers notebook "Multi-agent teams under latency pressure and budgets" (Python, published September 18, 2026), the extra briefs are left unstarted, and the lead learns how many from its tool result: the `spawned:` list is followed by a note of the form "(N not spawned: at most MAX_HELPERS helpers at once)". Finished helpers take up no capacity, so the limit covers concurrent helpers and not the total for a run. The `create_subagents` handler enforces it by subtracting unfinished helpers from `MAX_HELPERS` to get `free`:

```python
for brief in briefs[: max(free, 0)]:
```